**Q: I've run a breakdown diagnosis in Claude for Manufacturing. How does its result reach the next morning report, and is it reworked on the way?**

It arrives through Chain 4, "Breakdown to next report", one of the skill sequences in Anthropic's Claude for Manufacturing plugin. The daily-production-report skill is step 2 of that chain, following `breakdown-diagnosis`. The report skill's Step 7 folds the diagnosis's downtime record into the downtime log and the exceptions with no transformation, per `../../shared/contracts/downtime-record.md`. A diagnosis carried in this way stays labelled as advisory unless its contract says a technician confirmed it.